**I assumed the side panel was the only place you could use Claude in Chrome. Is that right?**

No, the side panel is one of three entry points to the Claude in Chrome extension, and each suits a different kind of job. Use the side panel when the work sits on the page in front of you and nothing else has to be open. Go through Claude Cowork when browsing is only one step in a longer job. Reach it from Claude Code when you are building the very site you are testing. The choice comes down to where the browser fits in your task: the whole task, one stage of it, or the place where you check your own development work.